Marcus pasted one oversized photo into Claude Code an hour ago. Since then, even plain text questions return the same image error, and he has been restarting sessions to escape it. He hasn't updated the tool in a long time.

When an image error such as `Image was too large` keeps coming back, the recommended step is to update Claude Code, because older versions had several ways of making these errors repeat. One matches his symptom: before v2.1.166, a pasted image could remain in the conversation, and the same error then repeated on every subsequent message. Other causes of repetition applied before v2.1.299. After updating, he should still resize large images before pasting them, or capture only the region he needs.